Seeing how the parts of a codebase relate and how data flows is the task that the Code Map template addresses. Line-by-line code review calls for a different template, named Diff Review. These two come built into Playground, a Claude marketplace plugin whose listing offers the example prompt "create a diff review tool for my PR changes" and whose output is one self-contained HTML file.